# Task budget questions and answers for Claude Platform developers

**What does a task budget do?** It tells the model how many tokens it has for a whole agentic loop, counting thinking, tool calls, tool results and output. A supported model such as Claude Opus 5.6 sees a running countdown and paces its work against it.

**Is the feature generally available?** No. Task budgets are in beta and work only on select models, so confirm that your model is supported on your platform before depending on them.

**Why does my request need an extra header?** Beta headers are how Claude Platform opens experimental features and new model capabilities ahead of their arrival in the standard Claude API. The one that unlocks task budgets is `task-budgets-2026-03-13`, and it is required.

**Where does the number go?** In a Messages API request, it belongs in `output_config.task_budget`, for example `{"type": "tokens", "total": 64000}`.

**Will generation halt once the count reaches zero?** The API does not stop Claude at the budget. The value is advisory, and Claude Opus 5.6 might occasionally go over when interrupting an action would be more disruptive than completing it. The enforced limit is `max_tokens`, which caps each individual request and ends it with `stop_reason: "max_tokens"`.

**My agent runs on Claude Managed Agents. Can I set one there?** Task budgets are not available in Managed Agents. Session budgets are the feature for capping spend in that product.